A nightly job at a small architecture firm should find a free hour and book a design review, then log one line saying what happened. Nobody watches the steps in between.

The Anthropic Python SDK's tool runner suits this. It executes the tools Claude requests and continues the conversation on its own, and chaining `.until_done()` runs that loop to completion and returns the final message. The method is in the beta messages namespace. With `create_calendar_event` and `list_calendar_events` defined as `@beta_tool` functions:

```python
final_message = client.beta.messages.tool_runner(
    model="claude-opus-5-6",
    max_tokens=1024,
    tools=[create_calendar_event, list_calendar_events],
    messages=[
        {
            "role": "user",
            "content": "Book a one-hour design review on March 30, 2026 with no conflicts.",
        }
    ],
).until_done()

for block in final_message.content:
    if block.type == "text":
        print(block.text)
```

`final_message.content` is a list of blocks, so the log line comes from the ones whose `type` is `"text"`.